Every Monday a growth marketer at a pet-supply store loses half his day assembling reports, and his manager wants evidence before trying anything new. He looks for published results. Anthropic's case study on Triple Whale reports what happened for early customers of Triple Whale's Claude-powered agents: their north star KPIs, meaning the headline metrics each business steers by, rose by upwards of 50%, and their reporting time fell by over 70%. When he passes this on, he keeps the qualifiers attached. The figures come from Anthropic's customer case study, and they describe early customers of Triple Whale. The reporting-time reduction speaks to his Monday problem, while the KPI increase is the number his manager cares about.